**Getting a multiple-choice activity from a PDF, notes, or an idea**

Someone holding a PDF, a set of meeting notes, or only an idea may want a multiple-choice activity built from it. One Claude marketplace listing describes that path: the PDF is uploaded, the notes are pasted, or the idea is described, and AI then generates the activity automatically. The result is said to be ready-to-play and fitted to what the user needs. These claims come from the listing for the Kahoot! plugin.